Mods are small TypeScript functions that change how Claude Code works. Anthropic introduced them on October 1, 2026, describing them as a way to change how Claude Code behaves and looks with a few lines of TypeScript. A mod can do four broad kinds of things: rewrite a prompt, add new UI, replace a built-in feature, or add entirely new functionality.